A journalist covering a Lithuanian trial has a case number from a press officer. She also wants earlier rulings on similar matters, including any from the ECtHR, and she'd like to know which tools Claude has for finding court decisions.

The Vasara plugin for Claude, a read-only tool for Lithuanian and EU legal research, includes these case-law tools:

- `get-court-case-by-case-number`
- `search-case-law`
- `search-specific-court-case-law`
- `search-echr-judgments`

They correspond to what Vasara offers for decisions: looking one up by case number or searching by topic. The first tool fits the number she already holds, and the three search tools fit her hunt for related rulings. Vasara's case law comes from the Constitutional Court, the Supreme Court, the Supreme Administrative Court, the CJEU and the ECtHR. She needs a free or paid Vasara account.